**Q: We send Claude Code traces to OpenTelemetry. I assumed our appended system prompt would show up on the spans automatically, but I can't find it. What am I missing?**

It doesn't appear automatically. Claude Code 2.1.346 (December 11, 2026) added `OTEL_LOG_SYSTEM_PROMPTS`, which puts custom and appended system prompts on OpenTelemetry trace spans. It is off by default, so you have to turn it on, and it applies to terminal and SDK sessions. The same release changed a related option: `OTEL_LOG_TOOL_DETAILS` began to also put the names of the tools offered to the model on trace spans. For prompts on spans, use `OTEL_LOG_SYSTEM_PROMPTS`; for the names of the offered tools, use `OTEL_LOG_TOOL_DETAILS`.